When audio and video from Zoom RTMS are streamed or muxed together in real time and must stay synchronized, a single connection carrying every media type is the better fit. That guidance comes from the RTMS connection reference in the Zoom plugin within Anthropic's knowledge-work-plugins repository. It calls the single-connection layout Unified mode, as opposed to the connection-per-media-type layout called Split mode.